# Worked example: theming a slide deck

This illustrative scenario traces what the theme-factory skill, from Anthropic's anthropics/skills GitHub repository, instructs Claude to do. A theme here means a set of colors and fonts applied to an artifact such as a deck.

A user has a finished slide deck and asks for it to be styled. Under the skill's instructions, Claude's first move is to display `theme-showcase.pdf`, the file that shows the pre-set themes, leaving it unmodified. Claude then asks which theme to apply.

The user narrows the options to five. The skill characterizes Ocean Depths as a professional and calming maritime theme, and Sunset Boulevard as warm and vibrant sunset colors. Forest Canopy offers natural and grounded earth tones, Modern Minimalist is clean and contemporary grayscale, and Golden Hour has a rich and warm autumnal palette.

"I'm torn between Forest Canopy and Golden Hour," the user writes. The third step of the skill is to wait for explicit confirmation of the chosen theme, so no styling happens yet. The user follows up with "Use Forest Canopy," which settles the choice and opens the fourth step, applying that theme's colors and fonts.

For the application itself, the skill directs Claude to read the theme file that matches Forest Canopy from the `themes/` directory. Claude is then to use the specified colors and fonts consistently through the whole deck, make sure that contrast and readability are proper, and keep the theme's visual identity intact on every slide.